After an engineer moves off a project, a Python script with Admin API credentials can drop them from that project's Claude Platform workspace. The script supplies the person's user ID first and the workspace ID by keyword, then reads `user_id` from the response to see who was removed. This does not work on billing members or organization admins for as long as they keep those organization roles. The Anthropic Python SDK call is `members.remove` under `client.organization.workspaces`.

```python
import anthropic

client = anthropic.Anthropic()

removed = client.organization.workspaces.members.remove(
    "user_01WxYzAbCdEfGhJkMnPqRsTu",
    workspace_id="wrkspc_01JwQvzr7rXLA5AGx3HKfFUJ",
)
print(removed.user_id)
```